Hannah set up a storage entry for her organization on Claude Platform last month and never attached it to anything. She expects it to disappear as soon as she asks, yet the API refuses with an HTTP 400.

In the response body, `error.details.error_code` is `external_storage_in_workspace_policy`. The beta Claude API endpoint Delete External Storage (`DELETE /v1/organizations/external_storage/{external_storage_id}`) returns this code when an Enterprise Frontier Safeguards workspace policy lists the External Storage as allowed storage. The storage can't be deleted for as long as the policy lists it. This holds even for storage that would otherwise be deleted at once, meaning storage that is pending configuration, available, or active but never attached. Retrying the same request won't help Hannah while the listing remains; the delete can go through only once the policy no longer lists that storage.